**Q: How do I pull the history of what happened in a Managed Agents session? Is there an endpoint for that?**

Yes. The Claude API's List Events endpoint, part of the beta Managed Agents sessions API, returns it:

```
GET /v1/sessions/{session_id}/events
```

Put the session's ID, a string, in the `session_id` path parameter. The response carries a `data` array of `BetaManagedAgentsSessionEvent` objects, each one an event recorded for that session, such as a `user.message` or an `agent.tool_use`. The array is ordered by each event's `processed_at` timestamp. The query parameters for time filtering, event type, sort direction and pagination are all optional, so the session ID is the only parameter you have to supply.